**Check running** means that a risk detection check is still in progress. Risk detection is the feature of self-hosted Claude Managed Agents that reviews the sessions of selected agents, and this status appears on the console's **Risk detection** page until the check ends. A check can take several minutes. Once it is over, the page lists the results.